**Replacing a long history with one message**

Dwayne's tabletop-game planning assistant drops the oldest messages when a chat gets long, and with them go the house rules that players agreed on early.

Manual context compaction fits better: Claude summarizes the conversation and the summary becomes the history. The Claude Cookbook (November 2025) showed this for tool-free chats with the Anthropic Python SDK:

```python
if total_tokens > COMPACTION_THRESHOLD:
    summary_response = client.messages.create(
        model=MODEL,
        max_tokens=4096,
        messages=messages + [{"role": "user", "content": SUMMARY_PROMPT}],
    )
    summary_text = "".join(
        block.text for block in summary_response.content if block.type == "text"
    )
    messages = [{"role": "user", "content": summary_text}]
```

`total_tokens` is the last response's input, cache and output tokens, `COMPACTION_THRESHOLD` is Dwayne's limit, and `SUMMARY_PROMPT` is his summarizing instruction. `client` is the SDK client and `MODEL` the model name. Afterward `messages` holds a single user message. Summaries still lose some detail, so his prompt should name the house rules as something to keep.